The request builder in a code-review bot was written for live pull requests: it turns on `stream`, sets `fallbacks`, and attaches tool definitions. Its author now wants to reuse that function to sweep 5,000 old pull requests overnight at a lower price.

Claude's Message Batches API (`POST /v1/messages/batches`) runs Messages API requests asynchronously at 50% of standard prices, and most Messages API features carry over, including vision, tools and caching. The builder still needs a batch mode, because a request inside a batch cannot set any of these:

- `stream`
- `speed`
- `fallbacks`
- `max_tokens: 0`

Async tools are excluded as well, meaning the wait tool and `status` on a `tool_result`. The author drops `stream` and `fallbacks`, checks for the other excluded settings, and keeps the regular tool definitions. In the Python SDK, each request's `params` is a `MessageCreateParamsNonStreaming`.